`scvi.model.TOTALVI.setup_anndata` registers an AnnData object for totalVI, the scvi-tools model for CITE-seq data (RNA plus surface proteins). As used in the scvi-tools skill of Anthropic's Bio-Research plugin, it takes `layer` for the RNA counts layer, `protein_expression_obsm_key` for the `obsm` entry with the protein matrix, and an optional `batch_key`.

```python
scvi.model.TOTALVI.setup_anndata(
    adata,
    layer="counts",
    protein_expression_obsm_key="protein_expression",
    batch_key="batch"  # Optional
)
```